Expiry on a Claude Files API file is permanent once chosen. The value passed as `expires_in_seconds` at upload fixes the end time, and it can't be changed afterward, whether to lengthen or shorten it. After that time passes, a Messages API request whose content block references the file's `file_id` fails. The file's `expires_at` field reports the fixed time.